`GET /v1/organizations/spend_limits/{spend_limit_id}` is the Spend Limits API endpoint that returns one configured spend limit by its ID. Its use is inspecting the row that a `spend_limit_id` field pointed to, such as the field on a member's effective spend limit row. The Spend Limits API is available to Claude Enterprise organizations only, and this call needs an Enterprise Admin API key with the `read:spend_limits` scope. The Python SDK exposes it in the beta namespace:

```python
client = anthropic.Anthropic()

spend_limit = client.beta.organization.spend_limits.retrieve(
    "spl_01AbCdEfGhIjKlMnOpQrSt"
)

amount = spend_limit.amount or "none"
print(f"id: {spend_limit.id}")
print(f"amount: {amount}")
```